# Case study: one tool library, two Claude API services

An internal library publishes user-defined tool definitions that two services import for their Claude API requests. The reporting service declares the code execution tool as `code_execution_20260120`. The forecasting service declares `code_execution_20260521`. The maintainer had to decide whether the library needed a variant for each.

**Caller values.** The library's `query_sales` tool is meant to be callable from sandbox code, so it sets `allowed_callers`, the array that restricts who can invoke a tool:

```json
"allowed_callers": ["direct", "code_execution_20260120"]
```

No second variant was required. The two code execution caller strings are interchangeable, so the forecasting service's `code_execution_20260521` request satisfies this tool. Had the library listed `"code_execution_20260521"` instead, the reporting service would have been satisfied equally.

**Tools with no caller list.** The `send_summary` tool omits `allowed_callers`. The default is `"direct"`, so the model calls it itself through a `tool_use` block in either service.

**Shared dispatch code.** Both services read the `caller` field of each `tool_use` block to learn which caller invoked a tool. One comparison serves both, since responses label a code execution caller `code_execution_20260120` no matter which version the request declared. A branch that waited for `code_execution_20260521` in a response would never run.

**Examples.** The maintainer added `input_examples`, sample input objects that show Claude how to call a tool, to `query_sales`. User-defined tools support the property. The code execution entries in each service were left alone, because server tools don't support it. It is also unavailable on the wait tool, `computer_toolset_20260801` and `browser_toolset_20260801`.